**Where does the Telegram plugin for Claude Code save its access settings? I just installed it and can't find a config file.**

The Telegram plugin (`telegram@claude-plugins-official`) stores its access and delivery configuration in `~/.claude/channels/telegram/access.json`. A missing file is not an error. Without it, the plugin acts as though the DM policy were `pairing` and every list were empty. In practice, the first direct message anyone sends your bot starts pairing: the bot answers with a 6-character code and drops the message. You approve that sender from your Claude Code session, for example:

```
/telegram:access pair a4f91c
```

The `/telegram:access` commands edit `access.json`, and the server re-reads it on each inbound message, so no restart is needed unless `TELEGRAM_ACCESS_MODE=static` is set.